Fatima switched her Python data-report agent to `bypassPermissions` mode so it would stop pausing. She kept a short list of approved read tools and expected it to act as a fence. The next run edited two files and executed shell commands.

In the Claude Agent SDK, `allowed_tools` doesn't restrict this mode. Under `bypassPermissions`, Claude Code also approves most calls to tools that aren't listed, such as shell commands and file edits. Blocking specific tools takes the `disallowed_tools` option:

```python
allowed_tools=["Read", "Grep"]
disallowed_tools=["Bash", "Edit", "Write"]
```

Deny rules are checked before the permission mode and hold even in `bypassPermissions`. If Fatima wants unlisted calls that would prompt to be denied instead, pairing the allow list with `dontAsk` mode is the locked-down setup.